# Forum Thread: "Same Claude Sonnet 4.5 model, one deployment broke and the other didn't"

**Original post.** We run Claude Sonnet 4.5 in two places. Our Claude API service began failing, while our Amazon Bedrock service still responds. Nobody on the Bedrock side saw an email. What happened?

**Accepted answer.** The two services sit on different schedules. `claude-sonnet-4-5-20250929` was retired on Anthropic-operated platforms on November 30, 2026. Retired means the model can no longer be used, and on the Claude API the Messages API answers such a request with a 404 `not_found_error`.

The operator of the platform decides which date counts. Anthropic runs the Claude API, Microsoft Foundry, Claude Platform on AWS and Claude Models on Google Cloud (Anthropic managed), and its published dates cover those four, with a platform named wherever its date differs. Partners run Amazon Bedrock and Claude Models on Google Cloud (Google managed), so a model's status and dates can be different there. Claude Sonnet 4.5 is available as a deprecated model on Amazon Bedrock (`bedrock-runtime`), which would explain your working service if it uses that endpoint.

**Reply on the email.** Retirement emails go to customers with active deployments of the model on the Claude API. Anyone on a cloud platform should check the applicable dates directly, and that includes cloud platforms Anthropic operates.

**Reply on prevention.** Follow Anthropic's four recommended habits. Revisit the deprecation documentation regularly, test newer models long before your model's retirement date, update to the recommended replacement (here `claude-sonnet-5-6`) as soon as possible, and contact the support team if you have questions or need migration help.